**Three ways to shorten a Claude conversation, compared by what happens to the reasoning**

A long conversation eventually has to shrink. On preserved-thinking models such as Claude Fable 5.2 and Sonnet 5.5, the method matters, because the Claude API rejects or drops a `thinking` block when anything sent before it has changed.

**Let the server do it (preferred).** Server-side compaction and context editing come first. Once a threshold compaction block is in place, checking of `messages` begins anew from there, but the `system` prompt and `tools` are still compared and must hold steady. Teams that want control over the summary can pass their own prompt through `instructions`. One consequence deserves attention: a threshold compaction with custom `instructions` summarizes with no view of the earlier thinking, whereas the summarizer in on-demand compaction (beta, dependent on model and platform) always reads it.

**Summarize everything on the client.** Simple compaction is the recommended client-side shape. The next request consists of one summary message and the new user turn, with no older turns or thinking replayed. The earlier reasoning is gone, and nothing can fail the check, as the summary is a plain user message.

**Summarize on the client and keep recent turns.** The retained turns were produced under a history that the summary has now replaced. Their `thinking` and `redacted_thinking` blocks must be stripped, while text and tool calls remain. A rolling scheme that keeps the last N turns incurs this loss each time it compacts.

| Method | Client work on thinking |
|---|---|
| Server-side | none required by the compaction |
| Simple compaction | none is replayed |
| Verbatim tail | strip from retained turns |